**Turning off Claude Code artifacts for one project**

To stop Claude Code from publishing artifacts (interactive pages on claude.ai) in a particular project, use that project's settings files, `.claude/settings.local.json` or `.claude/settings.json`. Any session that loads the file is affected, as long as Claude Code is at v2.1.242 or newer. The switch works in one direction only at this level, since writing `true` there won't re-enable the feature. The entry to add is `"enableArtifact": false`.